A director at a small charity has a board meeting tomorrow morning. She is drafting her notes in Claude and wants to look back at what the board discussed last time, without switching to another application. The earlier meetings are held in Otter.ai's meeting intelligence platform.

The Otter.ai listing in the Claude marketplace describes this use. According to that listing, Otter's MCP Server, the integration with Otter.ai's platform, helps teams review past discussions and prepare for meetings without leaving Claude.

The listing bases that claim on the server's tools, which find meetings by date, participants or topics and give access to full transcripts, summaries and action items. For the director, reviewing means finding the last board meeting by its date and reading the summary. Preparing means going through the action items before tomorrow. She gets the integration by choosing "Add to Claude" on the Otter.ai listing.